"Claude Code has been disabled for your organization" appears after an admin archives the Console organization's Claude Code workspace. Recovery takes three steps:

1. Ask an admin to contact Anthropic support (https://support.claude.com) to turn Claude Code back on.
2. After support does so, sign in again with the option that creates an API key. The first sign-in that creates a key also creates a new Claude Code workspace, without the old spend limits and settings.
3. Have an admin set spend limits and other workspace settings again on the new workspace.